**The same alert handled twice**

A freelance developer, Tomás, noticed that his support agent sometimes answered one incoming message twice. His endpoint recognized repeats by comparing signatures, and the signatures never matched. The Model Context Protocol Events Extension (SEP-3415, created 2026-10-05, status Final) explains why: when an MCP server retries a webhook delivery, it regenerates `webhook-timestamp` and `webhook-signature` and keeps only the same `webhook-id`.

The receiver has three checks to run on each POST:

1. It MUST verify the signature before processing anything.
2. It SHOULD reject a delivery whose `webhook-timestamp` is more than 5 minutes old.
3. It SHOULD deduplicate on `webhook-id`.

Tomás switches to storing `webhook-id` values and discarding any he has already accepted. That header identifies the delivered message and not the upstream event, which is named separately by `eventId` in the body.